**Two ways to give an uploaded file to a Managed Agents session**

An agent in Managed Agents can receive a Files API upload either in a message or in its sandbox. For the message route, send a `user.message` event whose `document` or `image` block names the file's `file_id`. For the sandbox route, mount the file as a session resource. It then appears, read-only, under `/mnt/session/uploads`.